A product designer at an incident-response company drafts a message for customers who lack a certain access level from Anthropic: "Your application was declined." Diego, the engineer, has to check whether the data supports that sentence.

It does not. On a Claude API user profile, the record of an end customer, each Cyber Verification Program tier in `programs.cyber.tiers` has a `status` with two values. `active` means the tier applies to the profile, and otherwise it is `inactive`. The response does not say why a tier is `inactive`. It can be in review, declined, withdrawn, never applied for, or approved but not applied to this profile.

Diego changes the message to say only that the tier does not apply at present. He reads the value from a retrieved profile, since a list gives `{}` for `tiers`. Beta headers `user-profiles-2026-09-04` and earlier omit `programs`.